**Shared mailbox and drafts both say "Can't check this email's label"**

*Since our Enterprise org blocked a Purview label, our team mailbox shows this on every message, and a colleague sees it on all her drafts. Same fix for both?*

They have different causes. While an organization blocks at least one Microsoft Purview sensitivity label, email in a shared or delegated mailbox shows "Can't check this email's label", because Claude for Outlook does not support these mailboxes. Your colleague's case matches another known behavior: in some older versions of Outlook, every draft shows the same message while a label is blocked. She can resolve it by updating Outlook or by using Outlook on the web.